Teams deciding where to send prompts to Claude have seven options. One is the Claude API and another is Microsoft Foundry. AWS accounts for three: Claude Platform on AWS, Amazon Bedrock, and Amazon Bedrock (bedrock-runtime). The remaining two are the Anthropic managed and Google managed variants of Claude Models on Google Cloud. Each of these platforms supports the Messages API, Anthropic's direct model prompting interface.